Picture a daily cron deployment in Claude Managed Agents that stays paused for three days. When it resumes, the three skipped firings are not made up; the agent next runs at the upcoming scheduled occurrence. This no-backfill behavior belongs to the operation that ends a pause, `POST /v1/deployments/{deployment_id}/unpause`, called UnpauseDeployment. Like other deployment endpoints, it requires the beta header `anthropic-beta: managed-agents-2026-04-01`.